**`resource_descriptor` and `config_changed`**

`resource_descriptor` is an optional string (or null) on two of the Compliance API activities about sync sources for a Claude project's knowledge base: `claude_project_sync_source_created` and `claude_project_sync_source_updated`. `config_changed` is an optional boolean (or null) found only on `claude_project_sync_source_updated`. The third type, `claude_project_sync_source_deleted`, which records a source being disconnected, defines neither field. Anthropic returns all three activity types from `GET /v1/compliance/activities`.